**When trial participants get a full exam and when a directed one**

Interim study visits call for a directed physical examination that concentrates on intervention-related findings, while the baseline and final visits call for a complete examination of every body system. Scans are assessed by RECIST v1.1, modified RECIST or WHO criteria, and they are kept in PACS as DICOM files. These are the instructions that Anthropic's clinical-trial-protocol skill, in the healthcare plugin of the anthropics/healthcare repository, gives Claude for the imaging and examination parts of Section 8.2, Safety and Other Assessments.